# Can Thinking Be Turned Off? Options on Claude Opus 5, 5.5, 5.6 and Claude Sonnet 5.6

A developer building a short-answer chat feature on the Claude API may want less thinking, or may only want to keep the reasoning out of the interface. These are separate goals with separate controls.

**Goal: no thinking at all.** Claude Opus 5 allows this. Its thinking is on by default, so omitting `thinking` runs adaptive thinking, unlike Opus 4.8 and 4.7, where omission meant none. Send `{"type": "disabled"}` and keep effort at `high` or lower, since `xhigh` or `max` in that combination returns a 400. Claude Opus 5.6, Claude Sonnet 5.6 and Claude Opus 5.5 do not allow it. They always think, and both `{"type": "disabled"}` (at any effort) and a thinking budget return a 400.

**Goal: shallower thinking.** On those three always-on models, depth is set through `output_config.effort`. Their default is `medium`, whereas Claude Opus 5 defaults to `high`. Omit `thinking`, or send the equivalent `{"type": "adaptive"}`, and lower the effort.

**Goal: show only the answer.** Filter `response.content` by block type. Blocks of type `"thinking"` hold reasoning in `block.thinking`, and blocks of type `"text"` hold the answer in `block.text`.

This Python example meets the last two goals:

```python
response = client.messages.create(
    model="claude-opus-5-6",
    max_tokens=16000,
    output_config={"effort": "low"},
    messages=[{"role": "user", "content": "Suggest a title for my trip journal."}],
)

for block in response.content:
    if block.type == "text":
        print(block.text)
```